**An all-object `allowedEgressHosts` in Code sessions**

`allowedEgressHosts`, the egress allowlist of Claude Desktop on third-party (3P), affects Code sessions differently by device when every entry is an object (`host` plus `tools` or `surfaces`, version 20.3155.0 or later). On a device whose only configuration is a local configuration file, the list doesn't limit what MCP Apps in Code sessions load, and it doesn't turn on the Code session sandbox. On other devices, MCP Apps in Code sessions load from no website. To keep these closed, add `"none.invalid"`, an entry that matches no website, and leave `builtinBrowserAllowedDomains` empty.